**What is left after a prompt is spoken to Claude in Office**

Only text is left once a spoken prompt has been transcribed: the words in the composer, where the user's prompt is written. The audio goes to Anthropic as a stream so that it can be transcribed, and it is not kept afterward. This is how audio is handled by dictation in Claude for M365, which works in desktop Excel, PowerPoint, Word, and Outlook for organizations with direct Claude authentication.